**Q: New repo, first time using PagerDuty's risk plugin. Do I have to choose the PagerDuty service by hand every time I run it?**

No. When you run `/risk-score` on a new repo, the PagerDuty Pre-Commit Risk Score plugin auto-detects the PagerDuty service by matching the repo name. Alternatively, it lets you pick the service from a list. Once the repo is linked to a service, the plugin caches that mapping, so subsequent checks are instant. The mapping identifies the service whose active incidents and incident history the command checks against your uncommitted code changes.